**Changing models for one session only in Claude Code**

To try a different model in the Claude Code terminal without changing your default, press `s` while the model picker is open; that limits the switch to the current session. Selecting a model the ordinary way behaves differently, because it switches models and stores the selection as your default too. The picker in both cases belongs to the `/model` command.